**Does changing my OAuth app affect a pending connector review?**

*Q: My connector review for sign-up from your connector is pending in the Claude Console. The app review and the connector review are separate, so I can change the OAuth app without touching it, right?*

Not if the change starts a review of the app. When that happens, the open connector review request is canceled. The trigger is the app review starting, so consider that before changing the OAuth app that your live server uses. If you go ahead and the request is canceled, request the connector review again once the app's review has ended. Sign-up from your connector, which shows a **Continue with Claude** dialog box to people adding your connector, is in beta, and its behavior can change.